# Textbook passage: the three places a tool appears in Claude API agent code

A tool in a hand-written Claude agent (Anthropic Python SDK) shows up three times: as a definition that Claude reads, as a function that your program runs, and as a result that travels back.

**The definition.** Each entry in the `tools` array has a `name`, a `description` and an `input_schema`, which is a JSON Schema for the arguments. Anthropic's calendar tutorial defines `create_calendar_event` with three mandatory fields: the string `title`, plus `start` and `end` in `date-time` format. Two fields may be omitted. One is `attendees`, an array of `email` strings. The other is `recurrence`, a nested object whose `frequency` is `daily`, `weekly` or `monthly` and whose integer `count` is at least 1. Another capability is simply another entry in the array:

```python
{
    "name": "list_calendar_events",
    "description": "List all calendar events on a given date.",
    "input_schema": {
        "type": "object",
        "properties": {"date": {"type": "string", "format": "date"}},
        "required": ["date"],
    },
}
```

**The implementation.** Claude (the tutorial uses `claude-opus-5-6`) requests a call by returning a `tool_use` block with a `name`, an `id` and an `input`. Execution belongs to your code, which branches on the name and reports names that it doesn't know:

```python
def run_tool(name, tool_input):
    if name == "create_calendar_event":
        return {"event_id": "evt_123", "status": "created", "title": tool_input["title"]}
    if name == "list_calendar_events":
        return {"events": [{"title": "Existing meeting", "start": "14:00", "end": "15:00"}]}
    return {"error": f"Unknown tool: {name}"}
```

The return values here are hardcoded stand-ins for a real calendar.

**The result.** The output goes back in a `tool_result` block. Its `tool_use_id` copies the `id` of the call being answered, and its `content` holds the output, with the dict serialized by `json.dumps`:

```python
result = run_tool(block.name, block.input)
tool_result = {
    "type": "tool_result",
    "tool_use_id": block.id,
    "content": json.dumps(result),
}
```